Sometimes a loop must pause for a background job, and sometimes it only needs to pick up whatever is done. One Python call covers both for async tools on the Claude Messages API. Store futures in a dict keyed by `tool_use` id. A positive timeout blocks until the first one finishes or time runs out, while a timeout of 0 returns at once.

```python
from concurrent import futures

futures.wait(running.values(), timeout=0, return_when=futures.FIRST_COMPLETED)
finished = [tool_use_id for tool_use_id, future in running.items() if future.done()]
```

Remove each finished entry from the dict and build its final `tool_result`. Anthropic's loop wraps these steps around `futures.wait` in a function called `take_finished`.